**Making a pending bucket available in the Claude API**

A bucket that an organization registers with the Claude API as External Storage is saved as `pending_configuration`. Moving it from pending to available involves verification, and the beta endpoint that does both is Activate External Storage:

```
POST /v1/organizations/external_storage/{external_storage_id}/activate
```

Calling it again does not repeat the verification on storage that has moved on. Available, active and draining storage all come back as they were, without any check.